A bakery owner wants a website with her menu and opening story, but she has no idea how to lay out a page or write the code behind it. She can say what she wants; she just can't build it.

The Flint plugin, listed in the Claude plugin marketplace, is meant for this gap. It lets users build and manage websites through natural conversation, using Flint's AI website builder. The division of labor is simple: the user describes what they want in plain language, and Flint handles the design and implementation.

In practice, the baker installs the plugin, authenticates it, and writes requests as ordinary sentences. The plugin's listing gives an example of the style: "Add a contact form with name, email, and message fields". She supplies the description, and Flint decides how the form looks and builds it.